**Which tab receives a call that names none?**

The active tab does. With several tabs open in the browser your application operates for Claude's browser use tool (`browser_toolset_20260801`), a call such as this `get_page_text` input carries no tab selector, so your code should run it against the currently active tab:

```json
{}
```

To direct a read, click, keystroke, screenshot, form fill or script at a different tab, Claude adds the optional `tab_id` parameter. All members outside tab management offer it. Among the tab-management members, the parameter is mandatory on `close_tab` and `switch_tab`.